A warmed Claude prompt cache entry helps only if real requests begin with the same prefix, and they don't contain the warm-up's placeholder user message. Marking that message ties the entry to the wrong text, and so does relying on top-level automatic caching. A `max_tokens: 0` pre-warm therefore sets its breakpoint on the final block both requests have in common, either the tool definitions or the system prompt, using an explicit `cache_control`. In Python:

```python
system=[{"type": "text", "text": SYSTEM_PROMPT,
         "cache_control": {"type": "ephemeral"}}],
messages=[{"role": "user", "content": "warmup"}],
```